**Is there an analytics call in the Claude API that shows how many artifacts my organization made over a whole month, or does it only cover one day?**

The endpoint is described in terms of a single day. In the organization analytics part of the Claude API, the Get Artifact Activity endpoint returns artifact-creation activity for a given day. You call it with an HTTP GET request:

```
GET /v1/organizations/analytics/artifacts
```

The activity it returns is broken out by MIME type, the label that identifies a piece of content's format. So for the day in question, you see artifact creation separated according to the MIME type of the artifacts.